**First claude.ai, then the account team: when Claude Tag domain fixes leave the API**

Certain domain entries, the allow and block items of a Bundle, can't be modified through the Claude Tag API (beta, for Claude Enterprise organizations only). The place to change them is claude.ai. If the entry doesn't appear in claude.ai, the next stop is your Anthropic account team. Two error codes send you down this route. One is `domain_read_only`, for an update or delete aimed at a read-only entry. The other is `credential_host_restricted` on a domain entry request, for an attempt to allow a host that an entry beyond the API's reach blocks.